Before recommending a community plugin to her team, a lead developer wants to see which commands, tools and agents it adds, and whether it could intercept the Enter key while someone is typing a prompt.

Claude Code 2.1.333 improved its plugin check to answer both questions:

```bash
claude plugin validate
```

For a mod, an extension that works through Claude Code's `$` calls, the command now lists the names the mod spells at its `$.command.register`, `$.tool.register` and `$.agent.register` calls. It also lists mods whose `ui.key` hook may take Enter in the prompt box; `ui.key` is the mod event for keys pressed in the terminal. She reads the registered names, then checks whether the plugin's mod appears in the Enter list.